Trimming the safety margin to 10 seconds for fresher data trades latency for lost records on Claude Platform's Compliance API. An activity that is still being indexed is absent from the current poll, the next poll's `created_at.gte` begins after it, and nothing signals the omission. Later Activity Feed windows cannot recover it. With a documented indexing lag of 1 minute, and longer delays possible for Security posture activities, the setting at fault is a `created_at.lt` bound too close to the present.